**Test setup** is the check your bucket must pass before you create a workspace, if your organization has a Legacy Zero Data Retention (ZDR) arrangement and is adopting Enterprise Frontier Safeguards (beta) on Claude Platform on AWS. Once it passes, create the workspace, select the **Enterprise Frontier Safeguards** card, and choose your bucket under both storage settings. Select the card then, because the Claude Console doesn't allow it for an existing workspace on **Legacy ZDR**.